Marisol, a graduate student in history, keeps one long Claude conversation about her literature review and a separate project for her thesis. Her notes say things like "see the chat from early March," and she scrolls for minutes to find it. She wants her notes to link directly to the right spot.

Claude Desktop on macOS, Windows, and Linux supports deep links, URLs beginning with `claude://`, that open an existing chat or project by its ID:

```
claude://claude.ai/chat/{conversation-id}
claude://claude.ai/project/{project-id}
```

The ID is the UUID, a long unique identifier, found at the end of the chat's or project's URL in Claude. Marisol copies it from there and substitutes it for the placeholder in braces.

If the ID is missing or invalid, Claude opens her recent chats for a chat link, or her projects list for a project link. Landing on one of those lists is her cue to recheck the copied ID.